"I fixed one conversation, and the next player hit the same failure." A developer of a board game rules helper is describing an agent on Claude Managed Agents (beta, header `managed-agents-2026-04-01`). A web tool setting that the API once accepted had become invalid, so the session emitted `session.error` when it first initialized the tool and went back to `idle` without retrying.

Recovery has three steps, and the developer skipped the middle one:

1. Update the session's tools to fix the `web_search` or `web_fetch` setting.
2. Update the agent as well, so that new sessions begin with the corrected configuration.
3. Send a new `user.message` to continue the stopped session.

The first step repairs the session in progress, and the second keeps later sessions from starting with the bad value. The third is needed because the session does not try again by itself.